**Four questions about `tool_choice` and thinking on the Claude API**

*Can one Messages API request carry both `tools` and `thinking`?*
Yes. Thinking works alongside tool use. Claude can reason about which tool to select, and it can reason again when it processes what the tool returned.

*My request uses `thinking: {"type": "enabled", "budget_tokens": 10000}`. Can I force a tool call?*
No. That setting is manual extended thinking, the legacy mode with a token budget, and it supports two `tool_choice` values only: `{"type": "auto"}`, which is the default, and `{"type": "none"}`. Forced tool use is unavailable in this mode. Manual extended thinking itself is not supported on Claude 4.7 and later models, where it returns a 400 error.

*Does adaptive thinking lift the restriction?*
Mostly. With `thinking: {"type": "adaptive"}`, where Claude determines when and how much to think, forced tool use is accepted. Some models are exceptions, and Anthropic lists them under "Forcing tool use", so check your model there first. On a model that accepts it, forcing has a side effect: the forced call skips thinking. The response opens directly with the tool call and contains no `thinking` block, so code that expects reasoning in the first position of `content` will find the tool call there.

*Do I need a header for adaptive thinking to reason between tool calls?*
No header is needed. Thinking between tool calls is called interleaved thinking, and adaptive thinking does it automatically.

| Thinking mode | Forced tool use |
| --- | --- |
| Manual (`enabled`) | Not supported; `auto` or `none` only |
| Adaptive (`adaptive`) | Accepted except on the listed models; the forced call has no `thinking` block |